**I edited my MCP settings, closed the Claude for Desktop window and opened it again. That counts as a restart, so why did nothing change?**

It doesn't count. Closing the window leaves Claude for Desktop running, and changes to your MCP server configuration in `claude_desktop_config.json` will not take effect. A proper restart means fully quitting the application and then launching it again.

On macOS, press Cmd+Q or choose "Quit Claude" from the menu bar. On Windows, right-click the Claude icon in the system tray and pick "Quit" or "Exit". Linux users can right-click the tray icon and select "Quit", or run `pkill -f claude-desktop` in a terminal.